**Q: I ran `@Claude !configure` in my direct message with Claude, expecting a Configure page for the DM. It linked me to admin settings instead. Bug?**

That is the intended behavior in Claude Tag. The Configure page holds per-channel settings, such as channel instructions, and a DM with Claude doesn't have per-channel settings. So when `!configure` is sent in a DM, Claude gives you a link to the Claude Tag admin settings:

https://claude.ai/admin-settings/claude-tag

If what you wanted was a particular channel's Configure page, go to that channel and send `@Claude !configure` there. Claude then replies in the thread with the link to that channel's page on claude.ai.